**I pressed Enter on "Comment" in my Claude Design artifact and no text box showed up. Did it break?**

No, that's expected. In a Claude Design design or a Claude Slides deck, pressing Enter or Space on Windows (Return or Space on Mac) with focus on the "Comment" button in the artifact panel's header turns on comment mode. It doesn't open a box straight away. Comment mode means that whatever you choose next receives the comment. Two things confirm it worked: keyboard focus jumps into the artifact, and the button is renamed "Done commenting." From there, use Tab to reach what you want to comment on and press Enter to get the box. With view-only access, you can't add comments.